Who is in the room, and who is running it? Aisha is building a sidebar for a remote yoga studio's Windows app that shows the class title, the instructor and every attendee.

The Zoom Video SDK for Windows answers this through `IZoomVideoSDKSession`, the object for the current session, obtained with `sdk->getSessionInfo()`. Per the Windows API reference in the Zoom plugin for Claude, `getMyself()` returns the current user and `getSessionHost()` returns the host, each as an `IZoomVideoSDKUser*`. `getRemoteUsers()` returns all remote users as an `IVideoSDKVector<IZoomVideoSDKUser*>*`. The session's details come from `getSessionName()`, `getSessionID()` and `getSessionPassword()`, which all return `const zchar_t*` strings.

```cpp
IZoomVideoSDKSession* session = sdk->getSessionInfo();
IZoomVideoSDKUser* me = session->getMyself();
IZoomVideoSDKUser* host = session->getSessionHost();
IVideoSDKVector<IZoomVideoSDKUser*>* others = session->getRemoteUsers();
const zchar_t* name = session->getSessionName();
```

Aisha fills the title from the session name and lists the local user alongside the remote ones.